**Which models became the Claude Code defaults in December 2026**

The default Opus and Sonnet models changed on most plans and providers on December 21, 2026, with Claude Code version 2.1.354. The new Opus default, with 1M context at $4/$20 per Mtok (million tokens), was Claude Opus 5.6, identified as `claude-opus-5-6`. The new Sonnet default, also with 1M context but at $2/$10 per Mtok, was Claude Sonnet 5.6, identified as `claude-sonnet-5-6`. One place where neither was available yet on that date was the Mantle endpoint of Amazon Bedrock, `bedrock-mantle`.